A customer of your Claude-based product can match Anthropic's list and still not have zero data retention (ZDR), since matching only settles eligibility. You still have to mark that customer as eligible and keep their traffic apart from requests for customers who don't qualify. None of this asks anything of the customer, whom Claude Platform calls an "end customer." Hold on to the identifier of the file you matched against, because marking requires it: the eligibility list version's ID, which begins with `elst_`.